# Specification: a verified-choice wrapper for several SDK languages

This specification describes a small wrapper around the Claude Messages API that asks a three-option question and returns `A`, `B`, or `C`. Teams implement it in their own SDK language.

**Instruction.** The rule "give only the letter" applies from the first turn, so it goes in the top-level `system` field. Ruby names that field `system_`, and C# and Go name it `System`. A mid-conversation message with `"role": "system"`, available on supported models only, would be neither stronger nor weaker. It suits rules that start later, which this one doesn't.

**Thinking.** With `claude-opus-5-6`, thinking is on by default. If a caller selects a Claude 4.6 or later model whose default is off and wants thinking, the wrapper sends `thinking: {"type": "adaptive"}`.

**Validation.** A prefill (a developer-written final `assistant` message) sets a reply's opening, but a system prompt instruction can't promise one. The wrapper therefore checks every reply in three steps:

1. Locate the content block whose `type` is `text`.
2. Strip the surrounding whitespace from its text.
3. Accept the result only if it equals `A`, `B`, or `C`.

**Recovery.** After a failed check, the response's `stop_reason` selects the action.

| `stop_reason` | Meaning | Action |
| --- | --- | --- |
| `max_tokens` | The `text` block might be absent | Increase `max_tokens` and send again |
| `refusal` | Claude declined to respond | Retry on a different model |
| Anything else | The reply wasn't a valid letter | Send again, or report the failure to the caller |

Step 1 must tolerate finding no `text` block, because a response that stops at `max_tokens` might not have one.